**Shift log: a nightly report stops receiving Security posture data**

This log covers a job that calls the Compliance API's Security posture endpoint for a claude.ai organization. The engineer on shift has **Can view** on the Security posture page, a read-only setting in the **Security posture** row of a custom role.

**07:10** The report is empty. The job's log shows 404 from the Security posture endpoint.

**07:18** First guess: my custom role was edited yesterday and that broke the call. Dropped the idea, because the Compliance API does not look at any member's access to the page when it answers. Those role settings govern what members do on the page itself.

**07:25** Looked under **Organization settings** for "Security Center" and found no such item. The menu entry is **Security posture**, and **Security Center** is the heading of the page it opens, at https://claude.ai/admin-settings/security-center.

**07:27** The page has no results, just **Security Center is off**. Every member who can see the page gets that message while it is off. This accounts for the 404, which the endpoint returns for the organization until the page is turned on again.

**07:34** Worked out who could have done it. Turning the page off and on is limited to an **Owner**, a **Primary owner**, or a member whose custom role has **Owner access**. **Can view** and **Can manage** do not include it.

**07:50** An Owner replied. She chose **Turn off Security Center** from the actions menu at the end of the header row yesterday evening and did not know that the endpoint would be affected.

**07:52** She selected **Turn on**. Queued the job to run again.